Standup on Isaac's marketing team often begins with someone asking "what did I miss." Isaac has tuned his own morning briefing and evening wrap in Claude Cowork, and colleagues have asked him to write up his setup so they can rebuild it by hand.

He can share the skills themselves. The /start skill writes a one-page start-of-day briefing, and /update logs what landed and slipped and queues tomorrow's opener. Both ship with the Productivity plugin for Claude Cowork. Once Isaac has customized them, they carry his channel list, his priority rules and his tone. Sharing the customized /start and /update with teammates lets anyone on the team start and end the day with the same one-page rhythm.